A partner reports that signups, sales or traffic have jumped, yet the user's own activity records tell a different story. That mismatch is a case in which one Claude marketplace skill says, in its description, that it should be loaded. The skill is what-if-the-detective-built-this, included in the plugin "What If the Detective Built This" by Lex, and it investigates suspicious results before anyone acts on them.